**I put `tickets:read` in my `wag` credential's `scope`, so the agent is guaranteed that permission, correct?**

Not guaranteed. For workload authorization grants in Claude Managed Agents (beta, available by request), `scope` lists the OAuth scopes you are asking for, separated by spaces. The MCP server's authorization server determines which ones are actually granted.

```json
{
  "type": "wag",
  "mcp_server_url": "https://mcp.example.com/mcp",
  "scope": "tickets:read"
}
```

The field is optional, and you can remove it if you need no scopes. The outcome then rests with the authorization server too: it either applies its default scope or refuses the request. The MCP server's documentation says whether to set the field.